**Q: I added a blocked channel pattern and turned off the channel's enable switch. That shuts Claude Tag off for everybody in a cross-workspace Grid channel, correct?**

Don't count on it. In a channel shared across workspaces in your Slack Enterprise Grid, neither a workspace's or channel's enable switch nor a blocked channel pattern reliably stops Claude Tag for everyone. Use these controls instead:

- Restrict who can use Claude, under **Claude's access > Channels > Slack** on the **Advanced** tab. Your own members without the required account or role lose access too.
- Run `/remove @Claude` in the channel. A member can add Claude back.
- Turn off the enable switch atop the **Slack** page's **General** tab. Already-joined threads and routines can keep running, and Claude also stops in other channels unless their workspace's or channel's own switch is on.